The Revolut X plugin for Claude has six market data tools: `get_currencies`, `get_currency_pairs`, `get_order_book`, `get_tickers`, `get_candles` and `get_public_trades`. Revolut LTD. makes the plugin, and analyzing markets on Revolut X is one of the activities that its Claude marketplace listing says users can do through natural language.